`tool_addition` and `tool_removal` are the two blocks that change the tool set from inside an appended `role: "system"` message under the Claude API beta `inline-tools-2026-09-15`. In a `tool_addition`, the `tool` field has the type `tool_definition`, and its `definition` holds the whole `tools` entry: name, description and `input_schema`. A `tool_removal` carries no definition; it withdraws a tool by reference.

```json
{
  "role": "system",
  "content": [
    {
      "type": "tool_addition",
      "tool": {
        "type": "tool_definition",
        "definition": {
          "name": "find_invoice",
          "description": "Look up an invoice by its number.",
          "input_schema": {
            "type": "object",
            "properties": {"number": {"type": "string"}},
            "required": ["number"]
          }
        }
      }
    }
  ]
}
```